Twenty minutes after hanging up with a prospective client, a wedding photographer still owes a written note about what they discussed. She doesn't have the person's email address in front of her.

In the RingCentral plugin for Claude, the `call-followup-email` skill handles this job. It turns a recent RingEX phone call into a drafted follow-up email. The skill pulls the call from the user's RingEX call history, then resolves who was on the other end and what their email address is. That covers both things the photographer is missing: the written message and the address it should go to. Sending is optional. The skill produces a draft, and the email can also be sent if she wants that.